The `<frontend_aesthetics>` directive, a brief system-prompt block that steers Claude Sonnet 5 away from generic frontend design, pairs well with the two methods for design variety: giving a concrete spec and having the model propose options before it builds. For a fuller treatment of the same subject there is the frontend-design skill, found in the anthropics/claude-code repository on GitHub at this path:

```text
plugins/frontend-design/skills/frontend-design/SKILL.md
```